**We run Claude through Google Cloud. Can a refused request go to another model automatically?**

*Our team uses `claude-sonnet-5-5` on the Anthropic-managed Google Cloud offering. A colleague says automatic retry on refusal exists only on the direct API.*

Your colleague is mistaken. The feature is server-side fallback, which hands a refused request to a fallback model. It is in beta on both the Claude API and Claude Models on Google Cloud (Anthropic managed), and it uses the beta header `server-side-fallback-2026-07-01`.

`claude-sonnet-5-5` is supported. The full list is:

- `claude-fable-5-2`, `claude-fable-5-1`, `claude-fable-5`
- `claude-mythos-5-2`, `claude-mythos-5-1`
- `claude-opus-5-6`, `claude-opus-5-5`, `claude-opus-5`
- `claude-sonnet-5-6`, `claude-sonnet-5-5`